**Q: In Claude Code, whatever effort level I pick for my session carries over to subagents even when they run on another model, doesn't it?**

A: Not since Claude Code 2.1.317. That release changed subagents and teammates that run on a different model from the main conversation. They now use the effort level saved for their own model, or that model's default, instead of the session's effort level. The condition is the model mismatch: the 2.1.317 change is stated for subagents and teammates whose model differs from the one the main conversation uses.